Some rounds of work on a board-game rules helper rewrote Claude's instructions, some changed the lookup tools, and one fixed the parsing logic around the API call. The author has been marking each round with ad hoc words such as "wording" or "plumbing" and wants a consistent way to record which part was touched.

The hillclimb/v2 `state.json`, which feeds the eval report, has a field for this. Each `Variant` (one version under comparison) may carry `target`, an optional field limited to four values: `"system_prompt"`, `"skill"`, `"tools"` and `"code"`. Words like "wording" are outside that set, so looser notes belong in the free string `description`.

```json
[
  { "id": "v1", "target": "system_prompt", "description": "Quote the rule before explaining it" },
  { "id": "v2", "target": "tools" },
  { "id": "v3", "target": "code" }
]
```

A variant with no `target` is still valid.